Judging how fresh a web source is takes one field in a Claude Messages API search response: the time the site was last updated is given as `page_age`, with a value such as `"April 30, 2025"`. Beside it are the page's address in `url`, its name in `title`, and an encrypted string in `encrypted_content` that has to go back to the API in multi-turn conversations. The web search tool groups these four values into an object of type `web_search_result`.

```json
{
  "type": "web_search_result",
  "title": "Claude Shannon - Wikipedia",
  "url": "https://en.wikipedia.org/wiki/Claude_Shannon",
  "page_age": "April 30, 2025",
  "encrypted_content": "EqgfCioIARgBIiQ3YTAw..."
}
```